New Claude releases need capacity, and that is the reason Anthropic currently gives for deprecating and retiring older models. The trade-off is forced migration for people attached to a particular version, lost access for researchers, and risks related to safety and model welfare. Bringing past models back to the public is a hope with no stated date. Meanwhile Anthropic has committed to preserving model weights long term, as detailed in Commitments on Model Deprecation and Preservation (https://www.anthropic.com/research/deprecation-commitments).